Airtree uses Claude Cowork as the center of its operations infrastructure. According to Anthropic's Founder's Playbook, this unites data that used to be scattered across a dozen different tools and teams. When one person at Airtree builds a workflow automation with skills, everyone in the organization can use it to do the things on their to-do list that never got done.